**I already connected Google Drive to Claude. Isn't that all I need for it to edit my spreadsheet with me?**

No, live editing uses different connectors. Google Docs, Google Sheets, and Google Slides each have their own connector in Claude, separate from Google Drive. With them, Claude can create new Docs, Sheets, and Slides files and edit files live in a pane beside the chat, while you work in the same file at the same time. In Google Docs, Claude can also read and work with comments and suggestions.

The pane works on Claude on the web in Chrome and on Claude Desktop with the built-in browser turned on. The Google Drive connector keeps its own jobs: searching, uploading, and sharing files.